**`zoomSdk.promptAuthorize()`**

`promptAuthorize` is the Zoom Apps SDK method used to ask a guest or unauthorized user to authorize a Zoom App. In the Zoom plugin's guest mode example, part of Anthropic's `knowledge-work-plugins` repository, it is awaited inside the click handler of an authorize button. A try/catch block surrounds the call so that a failed prompt is logged to the console.

```javascript
document.getElementById('authorize-btn').addEventListener('click', async () => {
  try {
    await zoomSdk.promptAuthorize();
  } catch (e) {
    console.error('Authorization prompt failed:', e);
  }
});
```